`pause_turn`, the stop reason the Claude API returns when it pauses its server-side loop for server tools such as web search, can occur more than once in a turn. A continued turn may pause again. Check `stop_reason` on every response and keep continuing until a different value arrives. Put a cap on the number of continuations, as with any retry loop.